**New to Claude Code marketplaces. What does `strict` on a plugin entry actually control? Is it a validation level?**

It isn't a validation level. `strict` is a boolean on a plugin entry in `marketplace.json` that settles what happens when two places describe a plugin's components: the fetched plugin has its own `.claude-plugin/plugin.json`, and the entry also declares at least one component field. There are six component fields: `commands`, `agents`, `skills`, `hooks`, `outputStyles`, and `themes`.

With the default, `true`, Claude Code combines the entry's components with `plugin.json`. With `false`, it treats the overlap as a conflict and the plugin fails to load. If the plugin has no `plugin.json`, the entry is the manifest under either value.